Spending more on a research task does not always buy a measurably better result. Claude Fable 5.2 cost $2.16 USD per task at `medium` effort against $1.49 USD at `low`, and the rubric scores of 55.0% and 54.5% were not measurably apart; `high` reached 57.7% for $4.82 USD. Claude Fable 5.1 held 60.5% at both lower levels and got 63.0% at `high`. Test the model you actually ship, since effort's effect on research work varies. These Anthropic results come from DeepResearch Bench II.